According to its own description, the `architecture` skill in Anthropic's Engineering plugin (GitHub repository anthropics/knowledge-work-plugins) is meant for four situations. The first is choosing between technologies, with Kafka vs SQS given as the example. The second is documenting a design decision with its trade-offs and consequences. Reviewing a system design proposal is the third, and designing a new component from requirements and constraints is the fourth.